A commercial lawyer juggling several deals keeps each one as a separate matter. After requesting a short business write-up of a contract review, she wants to know where the file will land and whether notes from her other deals were consulted.

The stakeholder-summary skill in the commercial-legal plugin of Anthropic's claude-for-legal repository sets rules for this when matter workspaces are enabled. It instructs Claude to load the active matter's `matter.md`, which supplies matter-specific context and overrides. Outputs are written to that matter's folder:

```
~/.claude/plugins/config/claude-for-legal/commercial-legal/matters/<matter-slug>/
```

On her second question, the skill tells Claude never to read another matter's files unless `Cross-matter context` is `on`. These steps apply only with workspaces enabled; when they are disabled, which is the default for in-house users, the skill works from practice-level context instead.